Employee names, pay rates and per-person amounts stay inside the payroll connector during a monthly close, because they count as payroll data that belongs in the `payroll-prep` skill. What reaches the exported close packet is limited to the month's totals and a count of payroll runs. Anthropic's month-end-prep skill, part of the Small Business plugin, sets this limit for Claude in its payroll cross-check under the heading "Totals only, never people."